Support agents at a bicycle retailer complain that the reply drafter in their ticket tool, which calls the Claude API, keeps them waiting. The developer already suspects one folder and has no wish to explain the problem twice.

The claude-api skill has a subcommand for this: `/claude-api latency-optimize`, a workflow for cutting the time per completed task. Anything typed after the subcommand counts as the request, whether it is a path, a change to try, a target or a question, and the workflow starts from that text instead of asking again:

```
/claude-api latency-optimize src/reply_drafter
```

A request in plain words that leads to the workflow, such as "why are the drafts so slow?", is read the same way. Its goal is a shorter wait the developer can trust, or a straight answer to what was asked.